**Worked example: a calling campaign with ThunderPhone and Claude**

Suppose a user has a deployed ThunderPhone phone agent and wants it to call a list of contacts. The ThunderPhone connector for Claude can place outbound calls and run campaigns, so the work happens in Claude.

Consent comes first. ThunderPhone's listing says outbound calling requires consent from the people called, so the user's list holds only contacts who have given it.

Next is the phone number. The user asks Claude to search for a number and provision it. A user who already had SIP/VoIP (internet telephony) numbers could bring those instead.

The campaign is then assembled. The connector's campaign tools include `create_campaign`, `add_campaign_contacts`, `campaign_action` and `get_campaign_stats`. Claude creates the campaign and adds the contacts. When the user asks to start it, nothing changes until a second confirmation step is completed.

Partway through, the user asks for the campaign's statistics and decides to pause. The pause goes ahead without waiting for confirmation, and a stop would be treated the same way.

With the campaign paused, the user examines one call. The connector exposes a call's status, transcript, grade and recording link, along with exports. Claude can look up the call with `get_call`, read what was said with `get_call_transcript`, check its grade with `get_call_grade`, and fetch the recording link with `get_call_audio_url`. For exporting calls, the tool is `export_calls`.